Web search on the Anthropic API, introduced on May 7, 2025, came with a list of use cases from Anthropic that included financial services and legal research. For financial services, Anthropic described building AI agents that analyze real-time stock prices, market trends, and regulatory updates. For legal research, it described creating tools that access recent court decisions, regulatory changes, and legal news.